**My Claude Code mod's `tool.call` handler fires for every single tool and I'm filling it with if statements. Is there a cleaner way to narrow it?**

Pass a filter as the second argument to `on`, between the event name and the handler. Claude Code calls this filter a matcher. It's an object whose fields are compared with the fields of the event, and the hook runs only when every field matches, so a single mismatched field means the hook is not run for that event.

In this JavaScript line, `hook` is your handler function:

```javascript
on('tool.call', { tool: 'Bash' }, hook)
```

The matcher's `tool` field is compared with the event's `tool`. `hook` runs for Bash calls, and a call to another tool, such as Read, doesn't reach it.